**What is binder-gauntlet, and when in a project would I reach for it?**

Binder-gauntlet is a skill in Anthropic's anthropics/life-sciences GitHub repository. It is a validation and developability gauntlet for de novo designed protein binders and miniproteins, and it works against any protein target. The situation it addresses is one where designed binders have been scored only by a structure predictor's confidence metrics, such as ipSAE, ipTM or pAE. It is meant to be used at two points: before designs are ranked, filtered or finalised, and at every selection round of a design campaign, where its results steer what happens next.